An MCP server entry written by `claude mcp add` holds the command that starts the server. Claude Code stores that command in `~/.claude.json` or in the project's `.mcp.json`, depending on the scope chosen. Whenever you begin a session in a project where the server is set up, Claude Code executes the stored command on your own computer. The server then keeps running until you exit Claude Code. A stored start command for a Python server looks like this:

```bash
uvx --from "mcp[cli]==2.4.0" mcp run /path/to/server.py
```